A product manager for a tutoring company is writing a description of a planned feature that turns online lessons into text. He has three questions for engineering: whether students will see the software in the call, what it collects, and whether the text arrives during the lesson or afterward.

The "Transcription Bot (Linux)" guide in the partner-built Zoom plugin for Claude answers all three for its design. The bot joins Zoom meetings as a visible participant, so it appears in the meeting under its own name; the sample code uses "Transcription Bot". It captures raw audio and streams it to a transcription service, with AssemblyAI and Whisper named as examples. The bot does not do the speech-to-text work itself, since that belongs to the service. The guide covers both timings: transcription can be real-time or post-meeting.